**Q: We run Claude Code through Amazon Bedrock. Can it end up on a different model than our default without us choosing one?**

Yes, in two situations, and both apply to Amazon Bedrock and to Google Cloud's Agent Platform. The first is at launch: a startup check finds that your default model is unavailable, and Claude Code can move to a fallback model. The second is partway through a session, when your account loses access to that default model.

Running `/model` inside Claude Code catches either switch, since it shows the model you are actually on. If responses on one of these platforms seem less capable than usual and no error has appeared, `/model` is among the first things to check.